**How to create the EFS storage roles with your own tooling**

These steps apply to customer-owned storage on Amazon S3 for Enterprise Frontier Safeguards (EFS, in beta), which keeps a workspace's Sealed Safety Data in your own bucket. Follow them if you build the AWS resources yourself instead of running the CloudFormation stack or the Terraform file. You need the CloudFormation template from the **Create in AWS** step of the Claude Console's **Connect storage** dialog.

1. **List the roles.** Select **Your own tooling** in **Create in AWS**. It shows role ARNs and an external ID. Make one IAM role per ARN, and give each exactly the name found in its ARN.
2. **Copy the policies.** Take each role's entire trust policy, along with its permissions, from the template. For the `transcripts` role, look in `TranscriptsRolePolicy`; for the `review` role, look in `ReviewRolePolicy`.
3. **Edit each trust policy in one place.** Put in the external ID displayed by **Your own tooling**. Everything else in the trust policy stays as copied.
4. **Fill in the permissions.** Swap the template's references for your real values, among them your region and the ARN of your KMS key.
5. **Compare by hand.** Check all the roles against the template. **Test setup**, the dialog's check of your configuration, reads neither the permissions nor the trust policy of any role.
6. **Stop editing.** Once the bucket and roles exist, leave the roles, the bucket, the bucket policy, and the KMS key's policy alone. Setting `ReviewExpiryDays` is the single permitted change, and Anthropic's checks fail if they find any other.